**Q: I'm writing an MCP stdio server. How do I know when the client wants me to quit? Should I just listen for signals?**

A: Watch your standard input. In the stdio transport of the Model Context Protocol (MCP), specification version 2026-07-28, servers SHOULD exit promptly when their standard input is closed or when reads from it return end-of-file. This is the primary graceful-shutdown signal, and it is the only portable one. POSIX signals such as `SIGTERM` are not available on Windows, and on POSIX systems they belong to forced termination. Exiting on end-of-file reduces the need for the client to terminate your process forcibly after waiting.